`MessageSelector` is the Claude Code keybinding context for the message list in the rewind menu. It has no actions or default bindings of its own. The list is navigated with the Select actions and their default keys, your `Select` bindings apply there too, and `Home` and `End` jump to either end. Use a `MessageSelector` block to change a key for this list alone by binding a Select action such as `select:accept` in it. Before v2.1.283, the list ignored `Select` bindings.